**Code review only, no logs, no bill. My boss still wants "a number" for each Claude API cost fix. What can I give her?**

Give her an ordering. When a Claude API cost profile comes purely from reading the request-building code, specific savings figures have nothing to stand on, so leave out both dollars and percentages. Sort each lever (a change such as caching the system prompt or batching offline work) into "largest / medium / small", or place it in an order-of-magnitude band. If she needs more precision, the route is better data: per-request `usage` logs or a reported bill total allow a percentage of the bill, and usage and cost reports allow a dollar range labeled `measured`.